**Q: We have several workspaces and I'd love to see which rate limits apply to one in particular. Is there a call for that in the Anthropic Go SDK?**

Yes, it is `client.Organization.Workspaces.RateLimits.List`. In the Anthropic Go SDK (anthropic-sdk-go), it takes a `context.Context`, the workspace ID as a string, and a query of type `anthropic.OrganizationWorkspaceRateLimitListParams`. The request is GET /v1/organizations/workspaces/{workspace_id}/rate_limits. The result is `(*pagination.PageCursor[anthropic.WorkspaceRateLimit], error)`, a page of `anthropic.WorkspaceRateLimit` items in the `PageCursor` pagination type. Do not confuse it with `client.Organization.RateLimits.List`, which lists organization-level rate limits and takes no workspace ID.

```go
limits, err := client.Organization.Workspaces.RateLimits.List(
	ctx,
	workspaceID,
	anthropic.OrganizationWorkspaceRateLimitListParams{},
)
```